While planning a surprise birthday dinner, Imani, a nurse using Claude Free, asked Claude for menu ideas in a chat she no longer needs now that the party is over. She scrolled through the messages looking for a way to get rid of the whole thing and found nothing obvious.

The option she wants sits behind the conversation's name. In Claude's consumer products, such as Claude Free, Pro and Max, deleting a single conversation takes three steps:

1. Navigate to the conversation to be removed, here the dinner-planning chat.
2. Click the name of the conversation at the top of the screen.
3. Select "Delete" from the options that appear.

These steps are for consumer plans; commercial products such as Claude for Work and the Anthropic API have separate instructions.